**Design note: checks that keep a Claude cost search from fooling itself**

Our eval-driven search looks for a cheaper configuration of a Claude-powered app at equal or better quality. This note records four practices and the reasoning behind each.

*Baseline transcripts are kept and read.* We repeat the unchanged configuration to measure noise. The same transcripts supply output-token share and turns per task, which feed the round-0 diagnostic of the model×effort walk, our comparison across models and effort settings.

*The optimizer states what would prove it wrong.* The optimizer, which proposes each round's change, registers predicted intervals and falsifiers, the outcomes that would declare a lever dead. There is measured support for this. In one search, both round-2 configurations came in just under the predicted intervals, and the optimizer said so and re-centered. Its round-3 falsifier then exposed the prompt lever as a no-win.

*Persistent failures trigger a grader audit.* A case that fails round after round points us at the grader before the prompt. One measured win claimed at +9 points fell to +3 on re-grading.

*Routers are not judged on hard cases alone.* A difficulty-router decides which requests need the big model. Given only a hard subset, it sends everything there and adds overhead with no return. We evaluate one only on the full traffic distribution, where its savings exist, and we treat those savings as paper figures until the predictor is tested.